**Q: We gitignore `report.html` for our `/claude-api build-eval` eval. I figured the script that builds it was somewhere in our repo, but grep finds nothing.**

It wouldn't be there by default. The lite report builder, `shared/evals/report/build-report-lite.mjs`, ships with the claude-api skill rather than in your repo. To regenerate `report.html`, first run any `/claude-api` command, which extracts the lite builder along with the skill's guides. Then run the builder with `node` on the eval's flow directory:

```bash
R="<base directory>/shared/evals/report"   # the "Base directory for this skill" shown when the skill loaded
B="$R/build-report.mjs"; [ -f "$B" ] || B="$R/build-report-lite.mjs"
node "$B" .claude/hillclimb/<flow>/
```

These lines use the full viewer's `build-report.mjs` when that file exists and fall back to the lite builder otherwise.